**Q: How do I read one part of a page instead of the whole thing?**

Use the `ref` parameter of `read_page`, the accessibility-tree tool in the browser toolset of the Claude Platform's beta Messages API. `ref` is an optional string (or null) holding an element reference, and the tool returns the subtree rooted at that element. If `ref` is omitted, the read starts from the page root. References such as "ref_7" come from an earlier `read_page` or `find` result, are scoped to the tab that produced them, and go stale after navigation or a major re-render.

```json
{"ref": "ref_7"}
```

Narrowing with `ref` also helps when output exceeds the tool's 50,000-character cap.